**Porting vault code from Python or TypeScript to Go**

Two verbs change when Claude Managed Agents (beta) vault code moves to Go: creating and fetching. The remaining four differ only in capitalization. Python and TypeScript reuse their six names for credentials, the secrets inside a vault, under `client.beta.vaults.credentials`.

| Action | Python / TypeScript | Go |
| --- | --- | --- |
| Create | `create` | `New` |
| Fetch | `retrieve` | `Get` |
| Update | `update` | `Update` |
| List | `list` | `List` |
| Delete | `delete` | `Delete` |
| Archive | `archive` | `Archive` |

The middle column is called on `client.beta.vaults`, and the last on `client.Beta.Vaults`.